Amazon Bedrock Model Distillation began supporting Claude 3 Haiku in preview on December 3, 2024. Distillation transfers knowledge from one model to another, in this case from Claude 3.5 Sonnet. Anthropic said a distilled Claude 3 Haiku could reach Claude 3.5 Sonnet-like accuracy for specific tasks while keeping the same price and speed as Claude 3 Haiku, which it described as its most cost-effective model from the previous generation.